**Handling tool permission decisions in code with the Python Agent SDK**

An application built on `claude-agent-sdk` that wants its own code to handle permission decisions can do so in a hook callback. The callback sees which tool is asking (`tool_name`), the parameters for it (`tool_input`), and sometimes the CLI's suggested permission updates (`permission_suggestions`). If the hook fires inside a subagent, `agent_id` and `agent_type` identify that subagent. The event is `PermissionRequest`, and the data follows `PermissionRequestHookInput`. This example only inspects the request.

```python
async def inspect_request(input_data, tool_use_id, context):
    print(input_data["tool_name"], input_data["tool_input"])
    print(input_data.get("permission_suggestions"), input_data.get("agent_id"))
    return {}
```